**Opening a role with Claude Cowork and the Human Resources plugin**

Claude Cowork can interview a hiring manager about a new role and turn the answers into a written role spec. Anthropic describes this as the "Open a new role" use case, intended for HR and estimated at 10 minutes. The result is a consistent role spec produced without a kickoff meeting. The interview itself is called the intake: the set of questions that establishes what the hire will own, which skills matter, and where the role sits.

A ready-made starting point comes from the Human Resources plugin for Cowork. The plugin bundles 9 skills that cover recruiting, onboarding, performance reviews, comp analysis, and org health reporting. Two of them concern a new opening:

- `/recruiting-pipeline` runs the hiring-manager intake and produces a complete role specification. It ships already structured to put the intake questions in order and to write its output to a spec template.
- `/interview-prep` is listed as drafting the external job description from an approved role spec.

The two skills therefore work at different stages. The first takes a manager's answers as input and yields the spec. The second takes a spec that has been approved and yields the description meant for an outside audience.

Installing the plugin is not a precondition for the intake. In organizations where an admin manages plugins, the Human Resources plugin may not be available yet. A manager in that position can skip the plugin step and type an intake prompt directly into Cowork, which works without the plugin.